Pianos, aquariums and spiral staircases all appear on the list of cases that a moving company's developer intends to explain to Claude before it drafts a single estimate. He has budgeted two weeks for the writing.

For an Agent Skill on Claude Platform (instructions in `SKILL.md` that Claude reads when relevant), that order is backwards. Extensive documentation written up front risks describing imagined problems and anticipating requirements that might never materialize. Evaluations should be created first.

He runs Claude on representative estimates without a Skill, documents the specific failures or missing context, and builds three scenarios that test those gaps. After measuring a no-Skill baseline, he writes minimal instructions: just enough content to address the gaps and pass the evaluations. If the aquarium case never shows up as a gap, it does not need a chapter yet.